**Q: I keep seeing "ASM" in Anthropic's bio-research plugin. What does it stand for, and what is it for?**

ASM stands for Allotrope Simple Model. It is a JSON-based standard for representing laboratory instrument data with semantic consistency. In Anthropic's knowledge-work-plugins GitHub repository, it is described in the ASM schema overview, a reference file that belongs to the instrument-data-to-allotrope skill inside the bio-research plugin. The file's path is `bio-research/skills/instrument-data-to-allotrope/references/asm_schema_overview.md`. That overview explains how an ASM document is structured, which metadata documents every output needs, which technique schemas exist, and which data patterns hold the measurements.